Helen is an Owner of her architecture firm's Claude Enterprise organization. Staff keep asking her to let Claude answer questions from the firm's files and chat history, and she has half an hour to get it running.

She should set up enterprise search, the "Ask Your Org" project on Team and Enterprise plans. Helen clicks "Ask Your Org" in the menu on the left of the screen, then "Set up for your org". The alternative button, "Disable", turns the project off for the team. Setup then prompts her to connect tools through connectors, which link Claude to work apps. She must choose one for Documents and one for Chat. An Email connector is recommended but optional, so she can skip it. Only enabled connectors will be available in the enterprise search project.